**Q: If I let Claude connect to one of my apps through MCP and later change my mind, I can take that access back, right?**

Yes, you can revoke permissions at any time. With the Model Context Protocol (MCP), the open standard that connects LLMs to external systems, an application exposes its tools and data through an MCP server. As Anthropic describes it in its October 31, 2025 article on MCP, each server requests specific permissions to allow Claude to access it. You decide whether to approve or deny that access, and an approval is not permanent, since you can withdraw it whenever you choose.